# How to free up room on MCP tunnels without breaking a live install

Claude Enterprise caps an organization at 10 MCP tunnels and each tunnel at 2 certificates from a certificate authority (CA). Clearing space is a joint task for an Owner in claude.ai and the person who runs the tunnel stack.

## Free a certificate slot

The cap shows up as **Limit of 2 certificates reached** in claude.ai, or as a 400 with `maximum of 2 non-archived certificates` in the setup component's log.

1. Work out with the stack operator which CA no install uses.
2. Revoke only that one. Any install still relying on a revoked CA fails requests immediately, and keeps failing until an Owner adds the CA again or you replace it.
3. Run setup again if it had failed. If you removed the failed install, add the cluster or host again.

## Free a tunnel slot

At **Limit of 10 tunnels reached**, or **This organization already has the maximum number of tunnels it may create**, remove an unused tunnel or ask your Anthropic account team about the limit. A removed tunnel is archived for good. Setup against an archived tunnel returns a 400, and the fix is a new tunnel.

## Check before you rebuild

Confirm that tokens can still be created. Setup tokens and connect tokens follow the organization's setting for new API keys, and **Creating tunnel tokens is turned off for this organization** means that the account team must tell you how to allow them. Existing tokens last until expiry, so ask before a connect token runs out.

Two other 400s have nothing to do with space. A disabled or revoked customer-managed encryption key has to be turned on again, and an error for your organization's configuration goes to the account team.